While reviewing a teammate's pull request, Henrik notices that their Zoom bot acts on any request that reaches its public address. He asks how the server could tell that a request really came from Zoom.

The answer in the `build-zoom-team-chat-app` skill, from the Zoom plugin in Anthropic's `knowledge-work-plugins` repository, is to recompute the webhook's signature and compare. The server first builds a string from `v0`, the `x-zm-request-timestamp` header and the JSON-stringified request body, joined by colons. It then computes the HMAC-SHA256 hex digest of that string, keyed with `process.env.ZOOM_VERIFICATION_TOKEN`. The request is accepted only if the `x-zm-signature` header equals `v0=${hash}`.

```javascript
function verifyWebhook(req) {
  const message = `v0:${req.headers['x-zm-request-timestamp']}:${JSON.stringify(req.body)}`;
  const hash = crypto.createHmac('sha256', process.env.ZOOM_VERIFICATION_TOKEN)
    .update(message)
    .digest('hex');
  return req.headers['x-zm-signature'] === `v0=${hash}`;
}
```

Henrik asks for the handler to call `verifyWebhook(req)` and proceed only when it returns true.